Every few weeks Ingrid emails her sixty colleagues a paragraph about how to spell product names and format dates, asking each of them to paste it into their Claude settings. Half of them never do. Ingrid is an owner of the company's Claude organization, which is on the Team plan.

She can use Organization instructions. On Claude Team and Enterprise plans, an owner of the organization may set org-wide guidance for how Claude should work. That guidance applies across a member's conversations, tasks and Code. It works alongside each member's own instructions, meaning their Instructions for Claude and any Project instructions, so colleagues keep their personal rules. Ingrid sets the naming and date conventions as Organization instructions, and the reminder emails are no longer needed.